Within 90, 180, or 365 days, depending on the lifetime that an Owner selected, one credential of a Claude Enterprise MCP tunnel has to be swapped for a fresh one. The swap is shared work: an Owner or Primary Owner issues the replacement, and the team running the deployment puts it in place. The credential in question is the connect token, which is what allows a tunnel client to connect and get the tunnel's requests.